**I only want to debug Claude API calls in a browser on my laptop. Which key should I use?**

Use a Developer API key that is scoped to a single workspace, and choose a workspace containing no production data. Give the key a short expiration at the time you create it. A credential placed in browser code can be copied by anyone who opens the page, so those limits narrow what a copied key could reach and how long it stays valid.

This setup is meant for developing or debugging on your own computer; otherwise, call the Claude API from your back end. With the Anthropic TypeScript SDK (`@anthropic-ai/sdk`), you also need to set the `dangerouslyAllowBrowser` client option to `true`, since browser support starts out disabled.